One admin page gathers every log for a birdwatching identification app, and its developer adds a panel titled "Everything Anthropic employees have ever touched." The company has two Claude Platform workspaces, and one of them writes its encrypted safety data to the company's own bucket.

The feature that feeds such a panel is Access Transparency, a record, available through the Compliance API, of access to an organization's data by Anthropic personnel. The title overstates it in two ways. The record extends only to what Access Transparency covers. On Claude Platform, it also has no record for data in customer-owned storage, the own-bucket arrangement that Enterprise Frontier Safeguards (EFS, in beta) requires.

The developer renames the panel "Access Transparency events" and notes that the bucket's data is outside it. Events reach the Activity Feed within 2 business days of the access.